The frontend-design skill in Anthropic's claude-plugins-official repository tells Claude to treat failure and emptiness as "moments for direction, not mood." An error message should explain what went wrong and how to fix it, speaking in the interface's voice rather than a person's. Errors do not apologize, and they are never vague about what happened. The skill describes an empty screen as "an invitation to act."